The owner of a beekeeping-supply shop assumes that his hive-advice assistant will be moved to a newer Claude model once the current one is phased out, the way his phone updates overnight. His contractor has to correct him. The assistant runs on Claude Managed Agents (in beta), and that service does not move agents to a newer model. Each agent stays on the model it was given.

The contractor looks up the retirement date on the Model deprecations page and works through five items before that day:

- Update each agent whose own model is retiring.
- Update each agent whose advisor model, the second model that it consults, is retiring.
- Update any agent that another agent lists, then the agent that lists it.
- Replace existing sessions with new ones, because a session can't change its model.
- Move each scheduled deployment to the new agent version.